While setting up machines for a game studio's build-triage agent, an engineer starts copying the Claude API key onto each one. His reasoning is that these machines run the studio's own crash-lookup function and have to send its answers back to the agent, so they must need the key.

That copy is unnecessary with a self-hosted sandbox in Claude Managed Agents (beta). The crash lookup is a custom tool, meaning a tool that the studio's code runs, and the sandbox worker returns its output as a `user.custom_tool_result` event. The environment key authorizes posting those results, so the Claude API key stays off the worker host. With the Python SDK, the worker's client authenticates with the environment key:

```python
import os
from anthropic import AsyncAnthropic

environment_key = os.environ["ANTHROPIC_ENVIRONMENT_KEY"]
client = AsyncAnthropic(auth_token=environment_key)
```